**HTTPS origin entries for allowed link URIs**

An HTTPS origin, such as `https://example.com`, is one form of entry in the allowed link URIs list, which a connector author submits to the Claude Connectors Directory so that Claude skips the **Open external link** prompt for declared destinations. Matching uses only the scheme and hostname. Paths, ports, and query strings are ignored. Subdomains aren't implied, so `https://app.example.com` and `https://docs.example.com` each need a separate entry.